Turn twelve of a Claude conversation returns a 400 about replayed thinking, so the agent's error handler drops those blocks and sends again. Turn thirteen is rebuilt from saved history, still contains the refused blocks, and fails. Turn fourteen fails too, and the pattern lasts until the conversation ends. The handler removed thinking without making the removal repeatable and without saving it. In Claude's preserved thinking this failure mode is called an unrecorded strip, and the way to avoid it is a strip that is both deterministic and recorded.